# Worked example: tracing the join token in a Zoom Video SDK iOS integration

Suppose a developer is building an iOS app on the Zoom Video SDK and wants to know how the app comes to hold the token it joins a session with. The iOS environment variables reference in the `video-sdk` skill of the Zoom plugin (a partner-built Claude plugin in Anthropic's `knowledge-work-plugins` repository) names three values that answer the question.

**The signing value stays on the server.** The developer sets `ZOOM_VIDEO_SDK_SECRET` on the backend. According to the reference, this variable is used for JWT (JSON Web Token) signing of the Video SDK token, and it is required on the server only.

**The token is produced by the backend.** `VIDEO_SDK_TOKEN` appears in the reference under the heading "Runtime-only values". The entry reads: "`VIDEO_SDK_TOKEN` is generated backend-side and sent to app for join." The developer has nothing to copy from a dashboard for this value, because the backend creates it at runtime and passes it to the iOS app so that the app can join a session.

**The app needs an address to fetch from.** `VIDEO_SDK_TOKEN_ENDPOINT` is a required variable, described as the "Token fetch endpoint used by iOS app". Its value comes from the developer's own backend config.

Put together, the three names have distinct roles. The secret signs and is required only on the server, the endpoint tells the iOS app where to fetch a token, and the token is the runtime-only value that the backend generates and sends to the app for the join.